A webhook event in Claude Managed Agents (beta) returns the event `type` and `id`. It does not contain the full object that the event concerns. After a delivery arrives, the receiver fetches that object directly with a `GET` call. Two benefits follow from this design: a retried delivery cannot hand over stale data, and every delivery stays small.